# Design note: who approves a Claude Code dynamic workflow on each surface

A dynamic workflow is a script that Claude Code executes in the background to orchestrate dozens to hundreds of subagents. How its launch is approved depends on where Claude Code runs and on the permission mode.

## Interactive use

A person answers. The CLI shows a prompt, while the Desktop app shows a card with the workflow name and places the progress view in the Background tasks side pane. How often the question comes up follows the mode:

| Mode | Approval asked |
| :- | :- |
| Manual, accept edits | Each run, unless **Yes, and don't ask again** was chosen for that workflow in that project |
| Auto | Once, at first launch. Any **Yes** saves consent in user settings for later launches. Never asked while ultracode (automatic workflow orchestration) is on |
| Bypass permissions | Never; the run begins at once |

## `claude -p` and the Agent SDK

No approval prompt is displayed. The launch is a Workflow tool call, evaluated like any other call in the session, so deny rules, ask rules, and `dontAsk` mode govern it. Something else has to supply the approval:

* **Configuration**: an allow rule for the Workflow tool.
* **The classifier**: in auto mode it reviews the call and can approve it.
* **The mode**: bypass permissions lets the workflow start.
* **Hook code**: a `PreToolUse` hook returns `"allow"`.
* **The host**: the MCP tool given to `--permission-prompt-tool`, or a `canUseTool` callback in the Agent SDK, approves the call.

One combination fails. In plan mode a workflow won't start on hook approval alone, so a design that uses plan mode should rely on a permission rule or on the host.